Seven plugins come built into the Claude Code binary, and anyone who wants to read their code can find it in the `mods/` folder of anthropics/claude-code, published in the form that goes into the binary. They are `easel`, `hipaa-default`, `privacy`, `agents-md`, `telemetry`, `diff` and `sec-default`. All seven follow one design: a hooks module with a single `register(on, options)` entry, which attaches functions of the form `($, e, next)` to events raised by the engine. A Claude Code plugin built this way is called a mod.